**Designing a review screen for a Google Cloud deployment**

A university library runs its research assistant on Claude Models on Google Cloud (Anthropic managed). A developer sketching a screen for staff assumes it can display any past message by ID whenever Anthropic flags something.

The Safety Cases API (beta) serves such a screen, within two boundaries that hold on both Claude Models on Google Cloud (Anthropic managed) and Claude Platform on AWS. First, a message is readable only if one of the organization's Safety Cases, the flagged-message cases that Anthropic sends for investigation, lists it. Second, a message sent with a user profile can't be read through the API.

The screen therefore shows only messages that a case lists in `transcripts`. For a listed message that carried a user profile, it turns to that message's Transcript file in the workspace's Case bucket, which is an option only when the workspace has one.